**We label every Compliance API remote session with `slack: null` as "never used in Slack." Safe assumption?**

No. A null `slack` object does not show that the session served no Slack conversation. On `GET /v1/compliance/apps/sessions/remote`, the object describes a Claude Tag session's Slack conversation, and it is null when `product_surface` is not `claude_tag`, for every session while the list is not narrowed to the products that it serves, and where no conversation is recorded. On the messages endpoint it is always null.

The value isn't fixed either. It can change, or become null, while the session exists, and that change alone does not move the session's `updated_at`.